**Starting a runner as a non-root user after the egress unit**

On a Linux VM, a Claude Code self-hosted runner should run without root and come up after the egress unit and the network. The example for Debian or Ubuntu on x86-64, part of the public beta Agent Proxy setup, does this with `User=claude`, `Group=claude`, `Requires=claude-runner-egress.service`, and `After=claude-runner-egress.service network-online.target`. Its start command names the secret file, uses `/workspace` as the base directory, and sets capacity to 1:

```ini
ExecStart=/usr/local/bin/claude self-hosted-runner --environment-secret-file /etc/claude/environment-secret --base-dir /workspace --capacity 1
```

All of these lines belong in `/etc/systemd/system/claude-runner.service`.